**I see a `401` in my MCP tunnel's proxy log. That means the tunnel is broken, doesn't it?**

Not if it came before sign-in, when a `401` is normal. To read the `mcp-proxy` log of a Claude Enterprise MCP tunnel install, find the `request completed` line whose `request_host` field holds the connector's hostname. Its `status` field is the response from your MCP server.

- `200` or `202` at the time of the request means that the tunnel works.
- `401` before the member has signed in is expected.
- A missing line, or a different status for the call, means that you need to find where the request failed.

Have the member click **Connect** in claude.ai, make a tool call, and judge by the line for that call.